Whether Model Context Protocol (MCP) revisions carry dates such as `2025-06-18` or semantic version numbers makes no difference to the feature deprecation timeline. The window runs from the moment a revision is released, so the identifier scheme plays no part. That independence lets two proposals address separate questions: retiring features inside a revision is the subject of SEP-2596, created on 2026-04-17, and switching from date-based identifiers to semantic versioning is what SEP-1400 proposes.